**Test setup reports that another organization has used this bucket. Is there a way to keep it, and what happens to the things Terraform already built?**

You need to start over with a different bucket name. For customer-owned storage on Google Cloud Storage in Enterprise Frontier Safeguards (beta), this message can come from **Test setup** in the Claude Console or from the Admin API's activate request. Delete the storage destination, which is Anthropic's record of your bucket (an External Storage in the API). Then repeat the bucket setup with a new bucket name and a new empty folder. The first apply's bucket, key, and roles stay where they are.

A bucket name that is already taken calls for the same restart. In that case, the first apply's key and roles stay in your project.